**Q: Here's my plan for the commerce-agents merchant agent: main model on Foundry, memory model left on the Anthropic API. The fields are separate in config, so they can live on separate platforms, can't they?**

They can't. In Anthropic's commerce-agents repository, all three model fields go through the same client: `model`, `memory_model`, and the merchant config's `analysis_model`. The fields let you name different models, but all three models must exist on the platform that the client targets.

If the client points at Microsoft Foundry, each field needs the name of a deployment in your Foundry resource, including the memory model, whose default name there is `claude-haiku-4-5`. Before moving platforms, confirm every model id in the role config against the target platform's catalog.